Logo Placement, a set of rules in the pitch-deck skill of Anthropic's anthropics/financial-services repository, covers how a company logo sits on investment banking slides populated from a PowerPoint template. The logo is typically positioned top-right. Its size must stay consistent across slides, and it must not overlap content. Top-right is described as the typical position, while avoiding overlap is stated as a requirement.